# Lookup Table: Where Each Value Sits in a Raw Claude API Stream

Developers who stream from the Claude API over plain HTTP, without an SDK, receive Server-Sent Events (SSE). Each event has an `event:` line that gives its type and a `data:` line that holds a JSON payload, and an empty line separates one event from the next. After the JSON is parsed, the useful values sit at different depths, which this table collects.

| Value needed | Event to watch | Path in the payload | Sample |
| --- | --- | --- | --- |
| Message identifier | `message_start` | `message.id` | `msg_...` |
| Kind of block that is opening | `content_block_start` | `content_block.type` | `text` |
| Next piece of text | `content_block_delta` | `delta.text`, when `delta.type` is `text_delta` | `Hello` |
| Block that has just ended | `content_block_stop` | `index` | `0` |
| Reason generation stopped | `message_delta` | `delta.stop_reason` | `end_turn` |
| Output token count | `message_delta` | `usage.output_tokens` | `12` |

Three rows deserve a remark.

The opening event of a text block does contain a `text` field, but it is the empty string. The words themselves come later, in the deltas.

The last two rows share one event, yet their values have different parents. The stop reason is inside `delta`, while the token count is inside `usage`, which is a sibling of `delta`:

```
event: message_delta
data: {"type":"message_delta","delta":{"stop_reason":"end_turn"},"usage":{"output_tokens":12}}
```

`message_stop` has no row because there is nothing to look up in it. Its whole payload is `{"type":"message_stop"}`, and its job is to mark the end of the message. The block-level marker is only slightly larger: `{"type":"content_block_stop","index":0}` adds the `index` that says which content block it closes.